# Worked example: comparing four Claude models for a cached agent loop

A team runs an agent on the Claude API with thinking enabled and prompt caching on. The agent has two habits: users type plain messages after tool use, and the tool set changes mid-conversation. The team checks each candidate against both.

**Claude Haiku 4.5.** Plain messages are costly here. Haiku models through 4.5, like Opus models before 4.5 and Sonnet models before 4.6, strip previously cached thinking blocks (stored reasoning from earlier turns) when a non-tool-result user message arrives with thinking enabled. Everything after the first stripped block leaves the cache, and `cache_creation_input_tokens` spikes on those turns.

**Claude Sonnet 5.** It falls under Sonnet 4.6 and later, so previous-turn thinking is preserved by default and plain messages keep the messages cache valid. It fails the second check: `tool_addition` / `tool_removal` blocks, the beta feature for changing tools without invalidating the cache, are unavailable on it.

**Claude Haiku 5.5.** Both checks pass. Default preservation covers Claude Haiku 5.5 along with Claude Fable 5, 5.1 and 5.2, Claude Mythos 5, 5.1 and 5.2, Mythos Preview, Opus 4.5 and later (including Claude Opus 5.6), and Sonnet 4.6 and later. The tool blocks cover Claude Haiku 5.5, Sonnet 5.5 and 5.6, Opus 4.8, 5, 5.5 and 5.6, Fable 5, 5.1 and 5.2, and Mythos 5, 5.1 and 5.2, behind `mid-conversation-tool-changes-2026-07-01` or `inline-tools-2026-09-15`.

**Claude Mythos 5.2.** It appears on both lists as well. One constraint matters if the team later moves a conversation elsewhere: thinking blocks from Claude Mythos 5.2 or Claude Fable 5.2 are unreadable to every model released earlier, so the API drops them when they are replayed to such a model.